**Q: Leadership wants numbers from our Claude Science pilot. What do we measure?**

Anthropic's Claude Science adoption roadmap names three metrics, measured against criteria defined upfront while champion groups run real analyses on real lab data with weekly check-ins.

Cycle time is the most common. It compares how long the pilot analysis took before Claude Science with how long it takes after, on the same dataset class. Keep-rate is how often a scientist or PI trusts the result without re-running it by hand. Cold-reproduce rate covers reproducibility: whether a different scientist, handed the provenance bundle for an artifact produced earlier in the pilot, can re-run it cold. The roadmap describes this third metric as specific to Claude Science.